A record label's style breaks conventional advice on purpose: clashing colors, lowercase headlines, blunt copy. Its art director, Tomás, worries that brand rules drafted by Claude will drift toward generic good taste and away from the label's own guide.

In Claude Cowork, two things used together address this. Tomás attaches the folder chip in the chat bar, which is the marker showing the selected working folder (for example, Brand / System-Source). He also writes "in this folder" in the prompt, as in "Turn the brand docs in this folder into a shared skill called /on-brand." The chip plus that phrase tells Claude that the label's guidelines are the authority, not what Claude knows about branding in general. The resulting skill, a reusable command, is then built on his documents.